**How should I lay out a ticket-triage prompt for caching?**

*Each Claude Messages API request has our triage rules, a product glossary, the customer's account details and the ticket text.*

Sort the pieces by whether they change. The rules and glossary are a static prefix, and the account details and ticket are a varying suffix. Arrange them like this:

1. Triage rules (same every time)
2. Product glossary (same every time), with `cache_control` on its final block
3. Account details (per request)
4. Ticket text (per request)

Reusable content belongs at the beginning of the prompt for best performance. The cache breakpoint, meaning the block you mark with `cache_control`, goes on the last block that stays identical across requests, which is the end of the glossary. Marking the account details or ticket would put it on a varying block that never matches.